**Q: My understanding is that the LSEG plugin's `/macro-rates` reports just the 2s10s slope for the yield curve. Is that all?**

No, it calls for three slopes. The `/macro-rates` command in the LSEG Financial Analytics Plugin tells Claude to compute the 2s10s slope (2-year versus 10-year), the 3M-10Y slope (3-month versus 10-year) and the 5s30s slope (5-year versus 30-year). The data comes from the `interest_rate_curve` tool, which Claude is told to call in two stages, list and then calculate, for the country's government curve. From that result Claude is to extract yields at standard tenors, or maturities, work out the three slopes, and then classify the shape of the curve.